Listing every block type a program knows about is not enough when matching on Claude API response content in Rust. A `match` with arms for thinking and text still needs somewhere for variants that the API may add later. The Rust SDK (the `anthropic` crate, in beta) therefore always requires a final catch-all on `ContentBlock`, typically `_ => {}`.

```rust
match block {
    ContentBlock::Thinking(block) => println!("Thinking: {}", block.thinking),
    ContentBlock::Text(block) => println!("Response: {}", block.text),
    _ => {} // the API can add variants
}
```